A catering company answers Claude's menu-costing queries from two machines in different kitchens, and each trusts a different root certificate. One certificate is close to its end date, and no slot is free. The company's Claude Enterprise MCP tunnel is at its limit of two certificate authorities (CAs). When two clusters or two first hosts each use one of them, the way to make room is to remove one install.

Choose the install whose CA expired or expires first, and remove any hosts added to it before removing the install itself. What follows depends on the remaining CA. If it needs no replacement, add the removed install again, without reusing a revoked CA, and stop. If it does need replacing, wait until the procedure's last step is done before adding the install back, since a new CA would take the room that the procedure needs.